**Exercises: completing a cloud account link in the Verification Portal**

Anthropic's Verification Portal links a cloud account to an Anthropic organization. Try each exercise before reading its answer.

**1.** For which kinds of account can the portal ask what the account is used for, and what can you answer?

*Answer:* It can ask for an AWS account or a Google Cloud project. You choose **Internal use** or **Customer use**.

**2.** A travel company's public website shows trip summaries that Claude writes. Visitors read them and have no box to type a prompt into. Which answer fits the AWS account behind the site?

*Answer:* **Customer use**. People outside the business use the service, and that holds even though they can't prompt the model or if they pay nothing.

**3.** The same company's analysts use Claude to study booking data, and its engineers use it for coding help. Which answer fits their separate Google Cloud project?

*Answer:* **Internal use**, which covers assistants, coding help and data analysis for you or your team.

**4.** Put these final actions in order: click **Done**, follow any further prompts, click **Verify**, wait for the portal to say that the account is linked.

*Answer:* Click **Verify**, wait for the message that the account is linked, follow any further prompts, and click **Done**.

**5.** Team A linked an AWS account for the Cyber Verification Program. Team B linked two Google Cloud projects to send user profile IDs. What does each team still owe?

*Answer:* Team A turns on program access for the linked account, a step that applies to AWS accounts and Google Cloud projects. Team B tells its Anthropic account team which projects it linked.